# How to page through an environment's work items with curl

These steps read the work items of an environment through the Claude API's beta List Work Items endpoint at `api.anthropic.com`.

**1. Put the environment key in a variable.** This endpoint wants the environment key as its bearer token and refuses a Claude API key. The commands below keep it in a shell variable called `ENVIRONMENT_KEY`. Claude Platform on AWS and Claude Models on Google Cloud (Anthropic managed) use their own credentials and URLs instead.

**2. Send the first request.**

```bash
curl https://api.anthropic.com/v1/environments/$ENVIRONMENT_ID/work \
    -H 'anthropic-version: 2026-10-21' \
    -H 'anthropic-beta: managed-agents-2026-04-01' \
    -H "Authorization: Bearer $ENVIRONMENT_KEY"
```

Both `anthropic-version` and `anthropic-beta` are optional headers on this endpoint. The values here match Anthropic's own examples.

**3. Choose how many items to get per call.** With no `limit` in the query string, the maximum returned is 20 work items. Any value from 1 to 1000 can replace that default.

**4. Follow the cursor.** Pagination is cursor-based. Read `next_page` from the response, and when it is a string, send it back as the `page` query parameter:

```bash
curl "https://api.anthropic.com/v1/environments/$ENVIRONMENT_ID/work?limit=100&page=$NEXT_PAGE" \
    -H 'anthropic-version: 2026-10-21' \
    -H 'anthropic-beta: managed-agents-2026-04-01' \
    -H "Authorization: Bearer $ENVIRONMENT_KEY"
```

Here `NEXT_PAGE` holds the `next_page` string from the previous response. The cursor is opaque, so take it from the response instead of constructing one. When `next_page` is null, there is no cursor to send.